**Budget memo: what the endpoint type does to the bill**

*To:* Engineering leads
*Re:* Spending on Claude Models on Google Cloud (Google managed)

**The premium.** For Claude 4.5 and later models, traffic sent to a multi-region or regional endpoint costs 10 percent more than the same traffic on the global endpoint. As an illustration, usage of Claude Sonnet 4.6 that comes to $2,000 on global comes to $2,200 on either of the other two types. On regional endpoints, the extra amount reflects the infrastructure cost of dedicated regional capacity.

**The baseline.** Global is the recommended endpoint type. A client selects it with the region value `"global"`, and its host is `aiplatform.googleapis.com`. Requests flow to whichever region has available capacity, so it fits services that want maximum availability and are flexible about data residency.

**What a regional endpoint buys.** Naming a region such as `"us-east5"` keeps every request in that region, through a host of the form `{region}-aiplatform.googleapis.com`. It is meant for single-region data residency or strict compliance mandates. The choice also limits the models: regional endpoints stop at Claude Sonnet 4.6 and earlier. A service that plans to adopt a newer model has to budget for a global or multi-region endpoint instead.

**Purchasing model.** Pay-as-you-go traffic is accepted on global, multi-region and regional endpoints alike. Provisioned throughput has to be checked model by model. Before committing to it, open the model's page from Google Cloud's "Anthropic's Claude on Google Cloud models" documentation and see which endpoint types offer it.